Before a computer-tool agent is upgraded to Claude Sonnet 5.6 or Claude Opus 5.6, its tool list needs checking for `computer_20251124`. Those models return HTTP 400, `does not support tool types: computer_20251124`. So do Claude Mythos 5.2 and Claude Fable 5.2 anywhere except Amazon Bedrock, and Claude Opus 5.5 on the Claude API. The upgrade revises the agent loop for member tool calls and sends a definition without `name` or display size, with no beta header: `{type: "computer_toolset_20260801"}`.